Picture a tunnel stack running in one Kubernetes cluster, and a second install of the same Claude Enterprise MCP tunnel about to start in another. The first install's self-made certificate authority (CA) can serve the new one, provided the tunnel shows it as active and setup hasn't refused it. No new CA gets created or added. You load the existing `ca.crt` and `ca.key` into the `tunnel-ca` Secret, then remove the copy of `ca.key` that you worked from. This shortcut applies to a CA made for the "Your own CA" option.